**Spot the shortcuts: a rushed memory change on Docker Compose**

An operator of self-hosted Claude Managed Agents wanted a larger event read limit, the cap on how many bytes of one thread's events the server reads into memory. The Compose `cma-server` container ships without a memory limit, which yields 512 MiB. The operator correctly gave the service 6 GiB (the instruction is 6 GiB or more) in `docker-compose.yml`, then ran this at once:

```bash
docker compose up -d --force-recreate cma-server
```

The command is right. Four things around it were skipped.

1. **Sessions were still active.** Recreate the container only after sessions are idle and their sandboxes have stopped. Otherwise you can interrupt sessions or lose unsaved memories.
2. **The shell had exported variables.** The terminal must have no `ANTHROPIC_`, `CMA_`, `SSL_CERT_`, or proxy variables set.
3. **The file options differed.** The stack had been started with extra `-f` options. The recreate command needs the same `-f` options or the same `COMPOSE_FILE` value.
4. **Nothing was verified.** Run `docker compose ps cma-server` and look for `healthy`.

A further check shows whether the change had its effect. The startup log prints an `event read limit` line with the value in use. While `limits.max_event_read_bytes` keeps its default, expect 1 GiB from a 6 GiB memory limit, or 2 GiB from 10 GiB.

None of these Compose commands apply on Kubernetes. There, the server chart's `server.resources.limits.memory` already defaults to 6 GiB. Raising it, along with `server.goMemLimit` when that is set, and then applying the change gives a larger read limit.